# Planning guide: how long can each gap in a session last?

An analytics product uses programmatic tool calling on the Claude API with `claude-opus-5-6`. In this feature Claude writes a script that calls the developer's tools, and the script runs through the code execution tool (`code_execution_20260120` or later). The containers are the ordinary code execution ones, with the same lifecycle. Sessions contain gaps, and each kind of gap has its own limit.

| Gap | What happens | Container ID on the next request |
|---|---|---|
| The backend is computing a result for a waiting programmatic call | The call times out after about 4 minutes | Required, or the API rejects the request |
| The user goes to lunch between questions | After about 5 minutes idle, the container is checkpointed | Optional, and sending it restores the container |
| The user returns the following week | The container is still inside its 30-day window | Optional, and sending it restores the container |
| The user returns after six weeks | The container expired 30 days after creation | Omit it to get a new container |

The first row is the tight one. Counting begins when Claude's code makes the call, which is earlier than the arrival of the paused response, so the backend has less than the full period. At the timeout, a `TimeoutError` is raised inside Claude's code. The paused response includes an `expires_at` timestamp, but it falls after that timeout and is the wrong value to plan around.

For the middle rows, the choice depends on whether earlier state matters. Passing the earlier ID, for example `container="container_xyz789"` in the Python SDK, keeps the state. Without it, the request runs in a newly created container.